Making a service account a member of a workspace through the Claude API is done with a POST request whose path names only the workspace:

```
POST /v1/organizations/workspaces/{workspace_id}/service_accounts
```

For authentication, the caller needs an OAuth access token carrying the `org:admin` scope, which comes from `ant auth login --scope org:admin` or a workload identity federation rule; an Admin API key will not be accepted. In the beta organization API, this operation is named Create Service Account Workspace Member.